# Adapting the Helm renewal commands to a Kustomize install named `tunnel-east`

Suppose that a Claude Enterprise MCP tunnel using your own certificates has an install deployed with Kustomize under the install name `tunnel-east`. A new `tls.crt` and `tls.key` have been issued and have passed their check. Two rules decide which commands to run.

The first rule concerns the tool. Installs deployed with Argo CD or `kubectl apply`, which covers Kustomize, follow the Helm instructions at any point where their tool has none of its own. On Helm, a renewed certificate reaches the install through the `tunnel-tls` Secret that `serverCertSecret` names. The default form, run in the directory holding the new files, is:

```bash
kubectl -n mcp-tunnel create secret generic tunnel-tls \
  --from-file=tls.crt --from-file=tls.key --dry-run=client -o yaml |
  kubectl -n mcp-tunnel patch secret tunnel-tls --patch-file /dev/stdin
```

The second rule concerns the name. Helm commands assume `values.yaml` and `mcp-tunnel` unless a step says otherwise, just as Docker Compose commands assume the install's deployment directory. An install with another name uses it wherever `mcp-tunnel` appears, including in steps on linked documentation pages. Both halves of the pipeline change:

```bash
kubectl -n tunnel-east create secret generic tunnel-tls \
  --from-file=tls.crt --from-file=tls.key --dry-run=client -o yaml |
  kubectl -n tunnel-east patch secret tunnel-tls --patch-file /dev/stdin
```

Confirmation comes from the `mcp-proxy` log, which shows `TLS certificate reloaded` within 2 minutes of writing the files. Repeat the write and the log check on each install of the tunnel. If the pods are in `Init`, delete them so that they restart, and leave out the log check.